**Decision guide: making a Claude agent work within its remaining space**

A long-running agent on the Claude API benefits from knowing how much room it has left. The right mechanism depends on the model.

**The agent runs on Claude Haiku 4.5 or Claude Sonnet 4.5.** These two models, and only these, have context awareness: they keep track of their remaining context window as the conversation proceeds. They can plan a long task around the space that is actually left instead of estimating it. No setup is involved. The feature has no switch, and the tags that carry the information are inserted by the API, so the application never sends them.

**The agent runs on any other Claude model.** It receives no context awareness tags. To hand a model an explicit budget, use task budgets. They are in beta and work only on models that support them, so confirm support for the chosen model first.

**The plan is to pick Claude Sonnet 4.5 for its context awareness.** Check the platform. Claude Sonnet 4.5 has been retired on Anthropic-operated platforms, which leaves Claude Haiku 4.5 as the context-aware model to consider there. Partner-operated platforms decide their own retirement schedules, so the model's status on one of them has to be checked with that platform.

**The window is being used up before the work starts.** Tracking or budgeting space does not create more of it. Tool definitions are part of the request and count toward the context window. Deferring them with the tool search tool reduces the context they consume.